The IP Author listing in the Claude marketplace carries a caution about what the plugin produces: "Results are research support, not legal opinions, and should be reviewed by qualified counsel." IP Author is a patent search and analysis plugin, and the statement follows its list of capabilities, which includes prior-art and freedom-to-operate workflows, file wrapper inspection and examiner comparison.